**Streaming input in the TypeScript Agent SDK: the final error result**

Streaming input in the TypeScript Claude Agent SDK means passing `query()` a stream of user messages as `prompt`. The session survives a cap result, but the loop throws when the last response ends in an error result, such as `error_max_turns` from the `maxTurns` cap. A try block around the loop lets the program continue past that throw.

```typescript
import { query, type SDKUserMessage } from "@anthropic-ai/claude-agent-sdk";

async function* turnPrompts(): AsyncGenerator<SDKUserMessage, void> {
  yield {
    type: "user",
    message: { role: "user", content: "Summarize the open TODOs in this repo" },
    parent_tool_use_id: null,
  };
}

try {
  for await (const message of query({ prompt: turnPrompts(), options: { maxTurns: 8 } })) {
    if (message.type === "result") console.log(message.subtype);
  }
} catch (error) {
  console.error(error);
}
```